**Preparing a GKE cluster for the latest self-hosted Claude Managed Agents release**

Preparation for a new install on Google Kubernetes Engine (GKE) begins with the cluster version: move to 1.36.3-gke.1767000 or later when possible. A cluster that can't get there needs automatic upgrades held, plus a migration of its sandboxes after the install and before that hold expires. Between the upgrade and any hold, the Agent Sandbox add-on gets switched on with this command:

```bash
gcloud beta container clusters update <cluster> --enable-agent-sandbox
```

Having zero sandboxes doesn't excuse a cluster whose add-on was previously enabled from checking whether migration is required.